**`Failed to refresh OAuth token: another Claude Code process is refreshing it or exited mid-refresh`**

Claude Code emits this message in non-interactive mode (`-p`) and in the Agent SDK. It reports that an expired claude.ai login needed renewing, but a different Claude Code process on the machine held the shared refresh lock or exited and left it behind. The structured error code is `server_error`. The full text is:

```text
Failed to refresh OAuth token: another Claude Code process is refreshing it or exited mid-refresh. This is usually transient; retry in a minute, and if it persists close other Claude Code processes or sign in again
```